After inheriting a long list of Claude groups from a predecessor, an identity administrator wants to sort them by how each one came to exist. Her first attempt was to infer this from naming patterns, which turned out to be inconsistent.

The answer is recorded on each group. The Claude API's List Compliance Groups endpoint (`GET /v1/compliance/groups`) returns a string field called `source_type` that says how the group was created. It holds one of two values, `direct` or `scim`.

```json
{
  "id": "rbac_group_012rppKaSVsmTo6NqRDXQXNF",
  "name": "Engineering Team",
  "source_type": "scim"
}
```

This excerpt shows three of a group's fields. The endpoint's query parameters are `limit`, `name_prefix` and `page`, so she fetches the groups and splits them on `source_type` in her own script.